Data retrieval is the third step of tool use, the pattern that lets Claude request and receive fresh information. In this step the developer's server runs code to fetch the information Claude asked for from external APIs or databases. Claude does not run that code in this flow. Its part is to ask for the data beforehand and to use the data once the application sends it back.